The replay protocol in Anthropic's On-Call Kit (`eval/replay.md`) spells out how to grade a diagnosis on each surface. In Claude Code, open a new session (fresh terminal, same repo). In Slack, start a new thread, and never grade in the thread that produced the diagnosis. Both use the same pasted three-part prompt:

```
You are grading an on-call diagnosis you did not write. Here is what was knowable at detection: [...]. Here is the diagnosis: [...]. Here is what actually happened: [...]. Grade ✅/⚠️/❌/🚫 per eval/replay.md and argue for the LOWER grade where torn.
```